**I'm a non-lawyer and I think our renewal was filed, but I haven't confirmed it with anyone. What does the ip-legal portfolio skill say I should do?**

Hold off on recording it as filed. The consequential-action gate in `/ip-legal:portfolio --update`, from the ip-legal plugin in Anthropic's claude-for-legal repository, says that an unconfirmed filing should not be recorded yet and lists what to bring to the attorney:

- the asset ID
- the jurisdiction
- the deadline type
- what the IP management system shows
- what you believe was filed and when
- the source of that belief

Claude is instructed to set the deadline's `status` to `filed` past this gate only after an explicit yes.